**Accepted and rejected: wording rules of the S&P Global earnings preview skill**

The `earnings-preview-single` skill, in the partner-built S&P Global plugin of Anthropic's `anthropics/financial-services` repository, generates an HTML earnings preview for a single company. Four of its rules govern how things are worded or labeled.

| Topic | The skill rejects | The skill requires |
|---|---|---|
| Quarter label | A quarter inferred from the calendar report date | The company's fiscal quarter as named in the earnings call |
| Valuation ratios | "trailing" or "forward" | LTM or NTM |
| Management quotes | Paraphrased, rearranged, merged or cleaned-up text in a `<blockquote>` | A word-for-word copy from the transcript |
| Narrative | Long multi-paragraph passages | Tight, punchy bullet points |

The quarter rule exists because many companies have non-standard fiscal years. The skill's example is Walmart, whose fiscal year ends Jan 31. A report in Feb 2026 therefore covers Q4 FY2026, and both Q4 2025 and Q1 2026 would be wrong labels.

LTM stands for Last Twelve Months and NTM for Next Twelve Months. Labeling is only part of the Ratio Nomenclature Rule: both LTM P/E and NTM P/E must be computed and displayed in the competitor comparison table.

Under the Verbatim Quote Rule, exact copying extends to filler words and sentence fragments, and sentences from different parts of the transcript may not be combined. When the exact phrase cannot be found, the point is paraphrased in the report's narrative voice with no blockquote formatting.

The preference for bullets comes from the Length Rule, which targets 4-5 printed pages for a report that is dense with figures and data.